Luis is adding video calls to a Windows app for real-estate agents. He has a window handle ready and no wish to write code that converts pixel formats. He wants the shortest route from a remote participant to a picture on screen.

That route is the Canvas API of the Zoom Video SDK for Windows, which the partner-built Zoom plugin's Windows reference (in anthropics/knowledge-work-plugins) recommends. The SDK renders directly to the app's window, so no YUV conversion is needed. Luis gets the user's canvas and subscribes it to his window:

```cpp
// SDK renders directly to your window - no YUV conversion needed
IZoomVideoSDKCanvas* canvas = user->GetVideoCanvas();
canvas->subscribeWithView(hwnd, ZoomVideoSDKVideoAspect_PanAndScan, ZoomVideoSDKResolution_Auto);
```

The three arguments are the window handle, the aspect mode and the resolution. The same reference warns that the call belongs in `onUserVideoStatusChanged`, after checking that video is on, because subscribing in `onUserJoin` causes error 2, `Internal_Error`.